`state` is the attribute of an Anthropic telemetry destination that says whether the destination receives deliveries. In the Anthropic Terraform provider's `anthropic_beta_telemetry_destinations` data source, it has two nested attributes, `enabled` and `disabled`. Under `disabled` sits `reason`, which is read-only. It records whether a caller or the API disabled the destination and, when the API did, why.